To add a new cloud or self-hosted environment through the Claude API, a developer needs to supply just one body value, a human-readable name. A configuration, a description, metadata and a visibility scope may be added, in the optional fields `config`, `description`, `metadata` and `scope`. The beta call that does this is Create Environment, sent as a POST to `/v1/environments`, and its single required parameter is `name`. A body can therefore be as small as this:

```json
{"name": "python-data-analysis"}
```